Moving an application among Microsoft Foundry, Amazon Bedrock, Amazon Bedrock (bedrock-runtime), Claude Platform on AWS, the Claude API, Claude Models on Google Cloud (Google managed) and Claude Models on Google Cloud (Anthropic managed) keeps its Messages API requests traceable, whichever Claude model is used. A trace is the full record of one request through a system. The feature shared by these seven platforms is OpenTelemetry tracing for the Messages API.